**What `contained` means**

`contained` is the `reach` value left over in the Claude Enterprise Plugins API once a plugin version has been found to be neither `remote` nor `privileged`. The typical case is a plugin holding only skills, commands and agents, where no file meets a privileged condition such as declaring a hook or pre-approving tools. Doubt does not earn this value. When the server cannot rule out a privileged condition, a version that is not `remote` is reported as `privileged`.